Plugin authors who want to see the `.claude/plugin-name.local.md` pattern in working Claude Code plugins have two analyzed cases: multi-agent-swarm and ralph-loop, both described as production plugins. Each stores configuration in YAML frontmatter at the top of a markdown file and puts longer text, a task in one case and a prompt in the other, in the body below it. The analysis lives in `plugins/plugin-dev/skills/plugin-settings/references/real-world-examples.md` in anthropics/claude-plugins-official, as part of the plugin-dev toolkit's plugin-settings skill.